**We've configured our Slack channel's Claude Tag settings carefully. If I attach a Bundle through the API, or remove one later, will those settings get overwritten or reset?**

They stay as they are. In the Claude Tag API, which is in beta for Claude Enterprise organizations, neither the attach request nor the detach request modifies the settings of the Slack channel or workspace involved. The attachment is tracked in its own record, called a Bundle target, which links one Bundle to one channel or workspace. You don't have to save the channel's settings before attaching and restore them after detaching, because neither request touches them.